Sofia, a research coordinator, talks to Claude in two Slack conversations. When it is just the two of them, Claude checks her calendar right away. In a group message with two lab colleagues, it waits for her permission, and she suspects something is broken.

Both behaviors are normal for personal connectors in Claude Tag, the tools Sofia added to her own claude.ai account. A one-to-one direct message (DM) runs on her own claude.ai account, so her connectors apply on their own there.

A group DM follows a different rule. Claude uses her connectors only after she allows it, and only for her own requests. Sofia gives permission when she needs her calendar in the group, and a request from either colleague in that same conversation doesn't use her connectors.